Reviewing his agent's traffic, Arjun sees a request to a Model Context Protocol (MCP) server every time the model asks what a skill's `templates/` folder holds. He suspects many of those round trips are unnecessary.

Under SEP-2640, the MCP Skills Extension (Final, created 2026-04-23), they often are. A skill's entry, returned by `skills/list` or `skills/get`, may carry a `resources` manifest that lists all of the skill's files. With that manifest in hand, the host MAY answer from the entry alone.

The optional method `resources/directory/read` remains useful in three cases: dynamically generated skills, whose entry says `"resources": "dynamic"`; resource trees that are not skills; and getting the server's current view of a directory without first refreshing the entry. Arjun can answer folder questions from the manifest and reserve the call, on servers declaring `directoryRead: true`, for those cases.